A bedtime-story app reads Claude's text aloud as it streams. Each time a long tale continues in a second request, the voice repeats the chapter that was in progress.

The repetition comes from Resumable Messages (beta, header `resumption-2026-10-08`; on the Claude API, Claude Opus 4.8 and Claude 5 and later models). The stream of a resuming request sends the incomplete block again from its start, and it marks the repeated output with `replayed: true`.

The fix has two paths. The path that presents output to the user, here the voice and the on-screen text, skips output that it already showed. The path that builds the block for storage takes every delta, replayed ones included. Filtering them out of that second path would drop the beginning of the block.